The Always allow limit on 11 Microsoft 365 connector tools in Claude (email sending, calendar, automatic reply, Teams messaging) is due to be removed on or after December 9, 2026. Until then, Team and Enterprise users under the limit must approve each use of a tool that an admin hasn't set to Always allow. Any tool an admin hasn't set by then changes to Always ask, unless the whole connector is set to Blocked. Organizations that have enabled HIPAA aren't part of these changes: they receive no notice, and neither setting Always allow nor adding the connector for the first time ends the limit.